`ID` in the C# and Go SDKs and `id()` in Java expose the `id` of a Claude Academy enrollment, one member's record in one course, as listed by the Admin API for Claude Enterprise organizations. The enrollment keeps this value when it changes, so a record returned on a later run can be matched with the copy read earlier. This Python SDK example stores records under it:

```python
client = anthropic.Anthropic()

by_id = {}
for enrollment in client.organization.academy.enrollments.list(
    order_by="updated_at", order="asc", limit=1000
):
    by_id[enrollment.id] = enrollment
```